**`claude -p` with `--plugin-dir` for testing a mod's command**

`claude -p` runs Claude Code in non-interactive mode. Paired with `--plugin-dir`, which loads a plugin directory for a single session, it checks a slash command added by a mod (a plugin with a hooks module, v2.1.287 or later) without opening an interactive session. For the example mod `first-mod`, whose `/tally` command prints a tool-call count:

```bash
claude -p "/tally" --plugin-dir ./first-mod
```

```text
first-mod: Claude has made 0 tool calls since this mod loaded
```